**Does the `Leads to` row list every later standard that builds on the one being checked?**

No, it is much shorter than that. Under the math reference of the k12-check-for-understanding skill, in Anthropic's k12-teacher-skills repository, Claude lists only the 1–2 most relevant forward-progression standards, meaning standards that come after the checked one in the progression. They are given by code.

`Leads to` is the last of six rows in the meta block, the labeled rows that describe a math check. It differs from the row just above it, `Prerequisite standards`, which looks backward, allows 1–3 standards, and pairs each code with a short gist.